**Q: If I pick a low `effort` value in the Claude API, that puts a firm limit on how many thinking tokens I pay for, correct?**

It doesn't. The `effort` parameter guides how deeply Claude thinks, but it guarantees no particular token count. The hard ceiling is `max_tokens`, which caps a request's total output: thinking and response text counted together. Because the two share that one limit, choose a value high enough to fit both. When the output reaches the cap, the response stops and reports:

```text
stop_reason: "max_tokens"
```

Use `effort` to influence depth, and `max_tokens` when thinking costs need a strict upper bound.